A freelancer quoting a price for a dog-training advice widget needs a ballpark for how token use shifts across Claude's three lowest spending levels. No test code exists yet.

Anthropic's sample comparison of effort levels gives a starting point. Effort is the Claude API setting for how many tokens Claude spends on a response. Across three runs on Claude Opus 5.5, with a prompt requesting a recommendation in under 200 words, the ranges were:

| Level | Output tokens | Thinking tokens |
| --- | --- | --- |
| `low` | 468–495 | 14–16 |
| `medium` | 540–569 | 77–97 |
| `high` | 450–578 | 19–116 |

In those Claude Opus 5.5 runs, `low` used few thinking tokens and `high` had the widest spread of the three. The figures belong to one prompt and one model, and others produce different counts. Before committing to a quote, the freelancer should sweep `effort` in `output_config` with real dog-training questions.